An @here prefixed with `[UNACKED]`, posted in the on-call channel with the rabbit-holes-eliminated list attached, is the last step when nobody acknowledges a page-severity finding or its escalation. Before that point the finding is escalated a single time after a timeout and never repeatedly. Acknowledgment requires a person to reply or react with 👀 in the incident thread, and posts by bots are ignored. This sequence is the escalation rule of the fictional webshop ONCALL.md in Anthropic's oncall-kit.